**The `inference_geos[]` filter**

`inference_geos[]` is an optional query parameter of Get Cost By Dimension (`GET /v1/organizations/analytics/cost`), a beta Claude API endpoint that reports cost in USD. It restricts the report to chosen inference regions and has three values: `global`, `us` and `not_available`. The last one selects rows whose region is unset. Per-region rows come from adding `group_by[]=inference_geo`. Organizations with HIPAA readiness enabled cannot use the endpoint and receive a 400 error.

```http
GET /v1/organizations/analytics/cost?starting_at=2026-09-01T00:00:00Z&inference_geos[]=us&inference_geos[]=global&group_by[]=inference_geo
anthropic-beta: analytics-usage-cost-2026-08-24
```